**After I set the `query` option, the method's own URL parameters stopped being sent**

*TypeScript SDK for Claude. I added one custom argument through `query` and expected it to sit alongside the rest. Also, can a header go in there?*

What you saw is how the option works. In the Anthropic TypeScript SDK, the `query` request option replaces whatever query parameters the method would have sent. To keep them, list them again inside `query` next to your custom argument.

Headers don't belong in `query`. They have a request option of their own, `headers`, passed in the same last argument:

```typescript
const message = await client.messages.create(
  {
    max_tokens: 1024,
    messages: [{ role: "user", content: "Hello, Claude" }],
    model: "claude-opus-5-6"
  },
  { headers: { "anthropic-version": "My-Custom-Value" } }
);
```

This example overrides `anthropic-version`, which might lead to incorrect types and unexpected SDK behavior.